**What each Claude Approvals classifier costs**

`claude/code_review`, when a Claude Approvals policy names it in an `if` condition or under `advisory`, can be billed as a Code Review when a GitHub pull request opens and at each push:

```yaml
    advisory: [claude/code_review]
```

A rule can read other classifiers too. For `claude/diff` and custom classifiers, each run that calls a model is billed. A custom classifier's `budget` key limits each of its runs.